Cutting off an end customer isn't necessary every time Anthropic limits how it serves their Claude Platform user profile. The limit might apply to some models only, and you don't have to stop serving the customer, provided it is a restriction that has an end date. You can recognize this case in the profile's `enforcement_actions` list: the action's `type` is `restriction` and its `expires_at` isn't `null`.